**`marketplace_sync_plugin_not_scannable`**

`marketplace_sync_plugin_not_scannable` is a warning code in the marketplace validation report of the Plugins API for Claude Enterprise organizations. It is validation's estimate that a plugin's files are too repetitive for the content scan. The report includes the warning even for an organization that does not scan plugins. Its absence guarantees nothing about the scan, which can end `errored` for a plugin that never received this warning.